**`shared.subject`, `shared.standard_code` and `shared.standard_text`**

These three fields of `differentiation.json` identify the subject and the standard of a lesson adapted by `k12-lesson-differentiation`, a skill in Anthropic's GitHub repository anthropics/k12-teacher-skills that turns an existing lesson into tiered versions. Under the skill's science mapping, the subject field takes a fixed string:

```
shared.subject: "Science"
```

The other two, `shared.standard_code` and `shared.standard_text`, hold the lesson's Performance Expectation (PE), the standard that the science lesson addresses. The PE is entered verbatim rather than paraphrased or shortened.